Omar opens a terminal that still has an outdated token value exported from an earlier experiment. His next command against a running connection stops with an error, and he worries that the mistake knocked out the connections he set up that morning.

They are intact. The MCP Inspector's mcpdo tool (v2) keeps connections in a background daemon, `mcpdod`, and every request to that daemon must carry a bearer token. No unauthenticated request path exists. A command presenting the wrong token to a live daemon fails loudly, and it never replaces that daemon, so the running process keeps what it holds.

Omar should look at the stale `MCP_INSPECTOR_DAEMON_TOKEN` value in that shell. Two further checks apply to all requests: the daemon compares tokens in constant time, and it rejects any request line larger than 1 MiB.